**The `mcp_oauth_validate` endpoint**

`mcp_oauth_validate` is the final path segment of the endpoint that validates an MCP OAuth credential in the Claude API's beta Vaults API. The operation is titled Validate an MCP OAuth Credential. It is called with the POST method, and its path includes the identifier of the vault, `{vault_id}`, and the identifier of the credential, `{credential_id}`.

```
POST /v1/vaults/{vault_id}/credentials/{credential_id}/mcp_oauth_validate
```